**Q: I'd like to try the Java MCP chatbot that uses Claude and Brave Search. Where does the code live, and how do I hand it my keys?**

The example is part of the `spring-ai-examples` repository. Clone it and change into the `brave-chatbot` directory:

```bash
git clone https://github.com/spring-projects/spring-ai-examples.git
cd spring-ai-examples/model-context-protocol/web-search/brave-chatbot
```

Next, export your two keys as environment variables, one for Anthropic and one for Brave Search:

```bash
export ANTHROPIC_API_KEY='your-anthropic-api-key-here'
export BRAVE_API_KEY='your-brave-api-key-here'
```

Both `ANTHROPIC_API_KEY` and `BRAVE_API_KEY` must be kept secure. After these steps, this Spring AI Model Context Protocol (MCP) client is ready to build with `./mvnw clean install` and start with `./mvnw spring-boot:run`.